A developer for an online shop notices that asking Claude about a discontinued product kills the whole connection. His lookup tool throws an exception when the item is missing.

The `build-mcp-server` skill's tool-design reference, in the `mcp-server-dev` plugin, says to return MCP tool errors rather than exceptions that crash the transport. An MCP tool error is a result with `isError: true` and a text message in `content`. The message should hold enough detail for Claude to recover or retry differently:

```typescript
if (!item) {
  return {
    isError: true,
    content: [{
      type: "text",
      text: `Item ${id} not found. Use search_items to find valid IDs.`,
    }],
  };
}
```

The reference notes that the hint about `search_items` turns a dead end into a next step. He replaces the throw with this return and names his own search tool in the message.